A developer joining a factory's automation team wants to know which part of the morning reporting setup saves machine positions and which part uses them later. In Anthropic's claude-for-manufacturing plugin, the floor layout contract, `floor-layout.md`, at contract version 2, answers this. A contract in this plugin defines the shape that a skill emits and a skill consumes, and this one defines the stored floor layout.

Both ends are the same skill. `daily-production-report` emits the layout at step 9a, and only in an attended setup turn. The same skill consumes it at step 9a on every later run to draw the floor view. The contract belongs to chain 3, because the morning report inside the pulse reads the same profile.